Memories are the individual text documents held in a Claude Managed Agents memory store, the beta feature that keeps information across sessions. A path, such as `/formatting_standards.md`, addresses each one. The agent isn't the only party with access: you can read a memory and edit it directly, either through the API or in the Claude Console. That direct access supports tuning what the store contains, importing content into it, and exporting content from it.